**When Claude builds more than was asked**

Extra files, needless layers of abstraction and unrequested flexibility in generated code are a known pattern with Claude Opus 4.5 and Claude Opus 4.6. A developer who sees this can add explicit direction to the prompt, for example: "Avoid over-engineering. Only make changes that are directly requested or clearly necessary. Keep solutions simple and focused." Anthropic's prompting guidance calls the behavior overeagerness and treats specific instructions toward minimal solutions as the fix.